**Worked Example: Competitive Intelligence With Collaborating Agents**

To illustrate collaborative multi-agent systems, in which autonomous agents communicate directly with no central controller, Anthropic's "Building Effective AI Agents" guide describes a hypothetical strategic consulting firm that gathers competitive intelligence.

1. A client requests a comprehensive competitive analysis, and the request is placed in a queue.
2. Pricing, product, marketing, financial, social media and strategic intelligence agents establish communication channels and divide monitoring responsibilities to avoid duplication.
3. Findings are shared continuously in real time. Pricing agents alert product agents about feature-price correlations, marketing agents pass campaign data to financial agents, and social media agents give sentiment insights to strategic agents.
4. All agents cross-reference their discoveries to identify contradictions, validate findings across multiple data sources and build corroborated competitor profiles.
5. The agents jointly integrate their insights, assess market opportunities and develop predictive intelligence about competitors' strategic moves.
6. A report agent writes the competitive landscape analysis, and the final report with metrics goes to the client.

Collaborative designs carry a difficulty that the guide treats as their key challenge. The more frequently agents communicate, the higher the computational cost and complexity. Such systems also show emergent behaviors, which appear without having been specifically programmed, and a small change can alter agent conduct unpredictably.

Success, the guide says, requires frameworks for collaboration rather than strict instructions. These frameworks define the division of labor, the problem-solving approaches and the effort budgets. The guide lists two additional challenges: preventing agents from bouncing tasks indefinitely and implementing robust conflict resolution mechanisms.